**Picking up an SSH session from my phone**

*I start Claude Code on my dev box through Claude Desktop's SSH connection, then I leave the house. Can I carry on from my phone, or from a browser somewhere else?*

Yes, with Remote Control, the feature for continuing a session from your phone or a browser. The order is:

1. Check that you meet the Remote Control requirements.
2. Send the session's first message in Claude Desktop.
3. Connect the session to Remote Control.

Desktop signs the session in with your Claude account, so no sign-in on the dev box is needed for this. If the task is long or runs overnight, keep Desktop running, signed in, and connected to the remote machine.